A computer science student, Ibrahim, has made an empty directory called `my-first-plugin` to learn how to package things for Claude Code. He knows some file has to tell Claude Code what the package is called, but he has no starting example.

That file is the manifest of a Claude Code plugin: a JSON file named `plugin.json` that gives the plugin's name and describes it. Ibrahim saves this as `my-first-plugin/.claude-plugin/plugin.json`:

```json
{
  "name": "my-first-plugin",
  "description": "A greeting plugin to learn the basics",
  "version": "1.0.0",
  "author": {
    "name": "Your Name"
  }
}
```

Of the four top-level fields, `name` is required and can't contain spaces, while `version` is optional. He replaces `Your Name` with his own. The `.claude-plugin/` folder holds this file only, so any skills he adds go directly under `my-first-plugin/`.